`/voice`, the Claude Code command that turns on voice dictation, is available only when your active sign-in is a claude.ai account. Otherwise it reports `/voice needs a Claude subscription` or `/voice isn't available with <provider>`. When you aren't signed in with a claude.ai account, run `/login`. Other credentials take precedence over a claude.ai sign-in: `ANTHROPIC_API_KEY`, `ANTHROPIC_AUTH_TOKEN`, an `apiKeyHelper` setting, or a third-party provider. If any of these is in use, remove it and then restart Claude Code.